Board members at a food bank skim past grids of charts. The development manager wants to present donation numbers as something they can read or watch, and she has been rewriting dashboard screenshots into paragraphs by hand.

Claude Data makes three formats besides dashboards, and any of them could suit this audience:

- **Scrollyteller:** scrolling stories built from the numbers
- **Visual short:** short videos that walk through the numbers
- **Visual analysis:** written summaries of the numbers

With the donation data connected, she asks Claude in a chat for the format she wants, such as "Turn this quarter's donation numbers into a data story." Whatever she creates is saved in the **Artifacts** tab. Claude Data is available on Pro, Max, Ultra, Team, and Enterprise plans.